**Reference: The 24 Tools of the MyGeotab MCP Plugin**

The MyGeotab MCP plugin, which brings live fleet data from MyGeotab into Claude, lists 24 tools on its page in the Claude marketplace. The four groups below sort those tools by what their names refer to, and together they account for all 24.

**Reports and dashboards (8 tools).** Five names start with "GetReport", and three others complete the group:
- `GetReportData`
- `GetReportSchedules`
- `GetReportStorageFile`
- `GetReportStorageFileFromCloud`
- `GetReportTemplateWithoutDetails`
- `GetExcel`
- `GetDashBoard`
- `GetDashboardJson`

The two dashboard names are capitalized differently: `GetDashBoard` has a capital B, while `GetDashboardJson` has a lowercase b.

**Vehicles, devices, faults and compliance (7 tools).** These names point to equipment and to the rules around it:
- `DecodeVins`
- `DismissFaults`
- `GetDevicesInformation`
- `GetPostedRoadSpeedsForDevice`
- `GetHosRuleSets`
- `EmissionEnrollDevices`
- `GetEmissionComplianceDeadline`

**Media (2 tools).** The smallest group is a pair:
- `DownloadMediaFile`
- `GetMediaUrl`

**Remaining tools (7 tools).** These names fall outside the three groups above:
- `Add`
- `Get`
- `GetCountOf`
- `GetEntity`
- `ListEntities`
- `AskDataAgent`
- `GetSkill`

Across the whole set, 17 names are `Get` or begin with "Get". The seven that do not are `Add`, `AskDataAgent`, `DecodeVins`, `DismissFaults`, `DownloadMediaFile`, `EmissionEnrollDevices` and `ListEntities`.